# Code review: a locked-down Claude Code print-mode call

The submitted script is meant to run the Claude Code CLI non-interactively (`-p`) on Linux with a narrow set of tools:

```bash
claude -p --session-id "nightly-run" --tools "default" \
  --settings ./settings.json "Check for type errors"
```

**`--session-id` has an invalid value.** The flag sets a specific session ID for the conversation, and it must be a valid UUID, for example `"550e8400-e29b-41d4-a716-446655440000"`.

**`"default"` may not be the set you expect.** On macOS, Linux, and WSL the default set of built-in tools omits `Glob` and `Grep`. Task-tracking tools are opt-in: you name them in `--tools`. For a narrow session, list tools explicitly, as in `"Bash,Edit,Read"`, or pass `""` to disable all built-in tools. `EndConversation` stays while any other tool remains.

**MCP tools are untouched.** `--tools` restricts only built-in tools, in a session that runs on the machine where you start it. Tools from MCP servers are denied with `--disallowedTools "mcp__*"`. If the job needs particular servers, use `--strict-mcp-config --mcp-config ./mcp.json`, which loads the servers you pass and skips those configured in places like `.mcp.json`, `~/.claude.json`, or a plugin. The built-in `claude-artifacts` server for publishing artifacts can still load unless artifacts are turned off for the session.

**`--settings` is an overlay.** Its values override matching keys in your `settings.json` files for this session, but most lists merge, and omitted keys keep their file-based values. It accepts inline JSON or a regular file of at most 2 MiB.

Suggested revision:

```bash
claude -p --session-id "550e8400-e29b-41d4-a716-446655440000" \
  --tools "Bash,Edit,Read" --disallowedTools "mcp__*" \
  --settings ./settings.json "Check for type errors"
```